**Permission to see course enrollments through the Admin API**

An active Enterprise Admin API key is not enough, on its own, to list who enrolled in which Claude Academy course. The key also needs a particular scope, a permission carried by the key. Without it, a call to `GET /v1/organizations/academy/enrollments` on Claude Platform is refused with this 403 message:

```
Missing required scopes. Got: {scopes} Needed: {scopes}
```

Create a key that includes the missing scope, which is named `read:academy`.